**Is there any reason to read the URL before I approve a fetch in Cowork?**

*Claude is only reading a page, right? I've been approving without looking.*

Read the address first. When Claude asks to fetch a link in a Cowork task on your computer, the prompt shows the address in full. An address can carry information from your task to the site, so a fetch can send something out as well as bring a page in.

The address you approve may also not be the last stop. A site can redirect Claude to another site, and Claude doesn't ask again when that happens. If an address looks wrong, select **Deny**, and Claude continues without the page. This prompt is in the latest version of Claude Desktop, and not every account has it.